An operations lead at a small furniture importer is comparing add-ons for organizing his team's work with Claude. Before installing one, he wants to know how wide its reach is: whether it handles only to-do items or covers more of a workspace.

The Claude marketplace listing for the xTiles plugin answers with a tool list. It names 24 tools, and each one begins with the prefix `xtiles_`. Their names cover nine kinds of things: projects, views, tiles, planners, tasks, workflows, collections, page layouts and users.

A few examples show the range: `xtiles_list_projects` for projects, `xtiles_get_view_content` for views, `xtiles_get_planner_content` for planners, `xtiles_update_task` for tasks, `xtiles_get_workflow` for workflows, `xtiles_get_collection_content` for collections, `xtiles_get_page_layout` for page layouts and `xtiles_search_users` for users. He can read all 24 names at claude.com/marketplace/plugins/xtiles.